nf-core/rnaseq 3.22.2 can be started with a minimal command that the nextflow-development skill in Anthropic's Bio-Research plugin gives as:

```bash
nextflow run nf-core/rnaseq -r 3.22.2 -profile docker \
    --input samplesheet.csv --outdir results --genome GRCh38
```

The `-r 3.22.2` option names the version and `-profile docker` names the profile. After those, `--input` points to the CSV samplesheet listing the samples, `--outdir` sets `results` as the output directory, and `--genome` selects `GRCh38`.